**A whiteboard conversation about the first back-end call in Linked billing**

Two engineers were planning Linked billing with Claude Platform OAuth, a Beta Service that might not be suitable for production use.

"I'll build the approval URL with all the parameters and redirect the browser," said Priya.

Tomás stopped her. "Linked billing requires a pushed authorization request, RFC 9126. Our back end posts the authorization parameters to `https://auth.claude.com/v1/oauth/par`. We get a `request_uri` back, and that value goes into the browser redirect."

"How does that endpoint know which product is calling?"

"Through our OAuth app, a registration in our Claude organization, meaning our company's organization account with Anthropic. It holds the client ID, name, logo, homepage, and redirect URIs. Customers who link for billing have Claude organizations too, but the app is registered in ours."

"A client ID only names us. What proves it?"

"A client assertion: a short-lived JWT that the back end sends to authenticate the app. The PAR, token, and revocation endpoints all apply RFC 7523 JWT client authentication. We still include `client_id` in the body. A confidential client could use a client secret instead."

"So we ask Anthropic to sign the JWT?"

"No, Anthropic is never the identity provider. That service runs in our infrastructure, signs the JWTs, and publishes its public keys as a JSON Web Key Set. Our organization registers it through Workload Identity Federation in the Claude Console, which makes Anthropic accept JWTs signed with our keys."

Priya noted one more detail: the assertion's `aud` is the app's configured audience, not the client ID or the full endpoint URL.